Lucas is building a mobile app alone and keeps two Claude Code sessions open, one for the server and one for the client. When a field gets renamed on the server side, he copies the explanation out of one session and pastes it into the other.

Cross-session messaging covers that hand-off. This Claude Code feature lets Claude message your other sessions, passing a message from one of them to another. For Lucas, Claude in the server session can send word of the rename to his client session.

It solves a different problem from subagents. A subagent is spawned on demand for a task, works in an isolated context and returns a summary, whereas cross-session messaging connects sessions of your own. Setup instructions, examples and configuration options are in the cross-session messaging guide.